A state file written by the Anthropic Terraform provider (`anthropics/anthropic`, in beta) is Terraform's record of the resources it manages, and some of that record is unprotected text. Agents' system prompts, the content of memories and skill files supplied inline all appear in it as plain text. Keep the file in a backend that encrypts it and limits who can read it. Secrets are handled differently: they belong in write-only arguments, which are recognizable by names ending in `_wo` and need Terraform 1.11 or later.